Merging two engineering teams leaves an insurance-claims summarizer with more workspaces than anyone wants. An admin lists candidates for archiving, and one of them is where requests made with the brokers' own credentials run.

That one has to come off the list. With Linked billing, the Claude Platform beta in which customers pay for Claude usage through their own Claude organization, each OAuth app has a default workspace (`connection_token_workspace_id`), and requests using a customer's own access token run there. Once a customer is linked, archiving it revokes every OAuth token that runs in the workspace. The action can't be undone.

Before archiving anything, the admin checks the app's **Client authentication** tab in the Claude Console, which displays the app's default workspace, and leaves that workspace in place. Moving the app to another workspace has its own procedure.